**`POST /v1/dreams` (Create a Dream) in the Claude API**

`POST /v1/dreams` is the Create a Dream endpoint of the Claude API. It starts a dream, which is an asynchronous job that reads one memory store together with the transcripts of past sessions and then produces a reorganized version of that memory store. The call does not wait for the work to finish. What comes back is the dream object, which the caller polls to get the result. The endpoint is in beta, so the request needs `dreaming-2026-04-21` in the `anthropic-beta` header.